**When the Claude for commerce merchant agent decides to change a price, it writes straight to my pricing system, right? That worries me.**

It does not write directly. In the Claude for commerce blueprint, each write that the merchant agent proposes becomes a staged change: a pending edit with a server-generated ID, displayed to the operator as a preview card. This holds for listing updates, price changes, inventory actions, promotions, and campaigns alike.

Guardrails limit what a change may contain. Examples are maximum price move, promotion depth, restock size, campaign budget, and protected fields. They are checked twice, once at staging and once more when the change is applied. Applying also requires a person's approval outside the conversation.